`claude_code_user_marketplaces_updated` is an activity type in Anthropic's Compliance API feed, which is read with `GET /v1/compliance/activities`. Its schema object is `ClaudeCodeUserMarketplacesUpdated`. The activity is recorded when a user's Claude Code plugin marketplace selections are updated on Anthropic servers. Three fields describe the change. The boolean `deleted_all` is true if a single request removed every one of the user's marketplace selections. `keys_deleted_count` gives the number of selections removed, and `keys_written_count` gives the number of selections that were added or whose source changed. Both counts are optional and can be null.